Adding organization rules to Auto mode in Claude Desktop on 3P (third-party mode) carries a risk: a list that contains only the new lines can replace the rules that Auto mode has built in. This applies to every list in the `autoModeRules` managed-configuration object, available since version 6.28899.2, whether it is `allow`, `soft_deny`, `hard_deny` or `environment`. To keep the built-in rules alongside the new ones, the first string in each list should be `$defaults`.